Leaving a test agent out of the review is the middle step when you enable risk checks on a self-hosted Claude Managed Agents server. Start in the console by selecting **Risk detection** and clicking **Turn on risk detection**. Next, uncheck the test agent and any others you want excluded. Be ready for costs before the final click, since the first check begins at once, passes recent session content to your inference provider, and is billed to you. That final click is **Turn on for all agents**.